Unlinking an AWS account from an Anthropic organization isn't something you can do on your own, so decide on the organization before linking an account to offer zero data retention (ZDR) to your customers on Amazon Bedrock. Look at where your user profiles live. When a Claude API organization contains them, that organization is the one to use. When they sit on Claude Platform on AWS instead, your Anthropic account team can tell you how to obtain ZDR.